`/optimization-review` is a read-only command in Windsor.ai for Paid Media, a Claude marketplace plugin from Windsor.ai. It reviews every connected ad account and finishes with a numbered list of proposed changes. The plugin's listing describes it as "safe to run as a scheduled task because it never applies anything", so the changes it lists remain proposals.